**Authentication methods in Claude Code**

Claude Code's authentication methods include credential variables, the `apiKeyHelper` setting, and OAuth login. Credential variables are environment variables such as `ANTHROPIC_AUTH_TOKEN` and `ANTHROPIC_API_KEY`. In interactive sessions, a key in `ANTHROPIC_API_KEY` needs a one-time approval, and a previously declined key is ignored until the `Use custom API key` option in `/config` is enabled. The `apiKeyHelper` setting can be placed in `~/.claude/settings.json` or in managed settings. These methods interact: while a credential for an organization's LLM gateway (a proxy in front of the model provider) is active, Claude Code uses it instead of the personal claude.ai login.